**Agent and environment are both created. What's the TypeScript call to start a Claude Managed Agents session?**

Use `client.beta.sessions.create`, passing a reference to the agent and the environment's ID:

```typescript
const session = await client.beta.sessions.create({
  agent: { type: "agent", id: agent.id, version: agent.version },
  environment_id: environment.id,
  async_tools: { type: "enabled" },
});
console.log(session.id, session.status);
```

In this snippet, `agent` is the object returned by `client.beta.agents.create` and `environment` comes from `client.beta.environments.create`. The `agent` field names both the ID and the version, and `async_tools` is set to `{ type: "enabled" }`. The session you get back exposes `id` and `status`. Reuse the same stored agent for later sessions instead of creating a new one each time.